**In my old hand-built agent loop I wrote helper tools for reading files and executing commands. I assume I port all of those over to Claude Managed Agents?**

Those particular helpers are already covered. Claude Managed Agents (beta) includes built-in tools for working in the sandbox, the place where a session runs. Bash runs shell commands there. File operations handle read, write, edit, glob, and grep on files in the sandbox. An agent can, for example, use glob to find log files, grep them for an error string, write a summary file, and run a script with Bash, all without a tool execution layer that you build.